**`@beta_async_tool` is not the async tools feature**

`@beta_async_tool` is the Python SDK decorator for tool functions written with `async def` when you use the async client with the beta tool runner. It concerns your own code. The Messages API's async tools, which let Claude keep working while a slow tool runs, are an unrelated feature despite the shared word, and the runner doesn't support them. However the function is declared, Claude waits for its result under the tool runner.